# How to set up a host AWS profile for Claude Desktop SSH sessions on Amazon Bedrock

These steps let the Claude Code engine in a Claude Desktop SSH remote session sign in to Amazon Bedrock with a profile on the SSH host. They need Claude Desktop 7.37095.0 or later and a Linux or macOS host.

Before touching any host, set `inferenceBedrockProfile` to the profile's name. If no name is set and the AWS folder is `~/.aws`, SSH sessions are refused unless a launcher (a program that the host names to start Claude Code) starts it. Then repeat the following on every host, for every user who connects.

1. **Add the profile.** Create it under the configured name in a `config` file, a `credentials` file, or both. The files belong in `~/.aws` or in the folder that `inferenceBedrockAwsDir` names. Because the engine signs in only through this profile, the profile has to name its own source of credentials. An instance role on the host isn't enough by itself.
2. **Limit its permissions.** Grant access to Amazon Bedrock and nothing more, since any `aws` command that Claude runs on the host uses the same profile. Protect the AWS files as well.
3. **Check the network.** Confirm that the host can reach the AWS hosts that the profile signs in through. Where the host reaches AWS only through a proxy, a profile that assumes a role doesn't sign in, even if it works in a terminal there.
4. **Sign in, if the profile needs it.** The user does this from a terminal on the host, and single sign-on needs version 2 of the AWS CLI there. Claude Desktop can neither perform nor renew this sign-in, so after it expires, turns fail until the user signs in on the host again.